**Decision Guide: Which Cloudinary Connector Tool Fits the Request?**

"Manage, transform and deliver your images & videos" is the tagline of the Cloudinary connector, which can be added to Claude from its Claude marketplace listing at claude.com/marketplace/plugins/cloudinary-connector. The listing identifies its tools by name alone, and this guide sorts some of them by the kind of request each name suggests. An asset is a media item, for example an image or a video.

**Is the goal to see what exists?** Pick the list tool for the type in question: `list-images`, `list-videos` or `list-files`. When the question concerns tags, the tool is `list-tags`.

**Is the goal to find particular assets?** Two tools are named for that, `search-assets` and `visual-search-assets`.

**Does the request add or inspect one asset?** Adding points to `upload-asset`, and inspecting points to `get-asset-details`.

**Does it change an asset?** The general name is `asset-update`. If the change is a rename of the asset's `public_id`, the connector has the more specific `asset-public_id-rename`.

**Is something being removed?** The object decides the tool. An asset calls for `delete-asset`, derived assets for `delete-derived-assets`, and relations between assets for `delete-asset-relations`.

**Should assets be related to each other?** The counterpart of that last deletion tool is `create-asset-relations`.

**Is the question about usage?** The Cloudinary connector includes `get-usage-details`, the one tool in its list with "usage" in the name.